**System prompt placement of the Agent Skills catalog**

System prompt placement is one of two common ways to give a model the Agent Skills catalog, which is the list of available skills with their names and descriptions. The agent adds the catalog to the system prompt as a labeled section and puts brief instructions on using skills just before it. Any model with access to a file-reading tool can work with this arrangement. Compared with embedding the catalog in the description of a dedicated activation tool, it is simpler and more broadly compatible.